Adam Webster, architect of the Claude-powered K-12 assistant RileyBot, sees AI as part of the solution to shortages in schools: "This isn't about taking jobs—it's about filling huge gaps in education." Anthropic's RileyBot case study notes that many schools struggle to find qualified teachers for subjects like physics and computer science, while others face budget constraints limiting individual support. Webster also said schools have a responsibility to introduce children to AI in a way that teaches good habits.